# Decision Guide: Which Approval Setting Governs Claude's Google Calendar Changes?

Once the Google Calendar connector is connected, Claude reads your calendar without asking by default. Changes, such as adding or deleting an event, depend on three settings: Permission mode, the connector's Tool permissions, and the approval mode of each scheduled task. Check them before you ask for a change.

**Does your message box have Permission mode?**

- *Yes.* Select **Manual** to approve each change yourself. The label can also read **Manually approve**. In Claude for iOS and Android, the setting is behind **+**.
- *No, because the box shows **Chat** and **Cowork** and you started in **Chat**.* Such a conversation has no Permission mode, and Claude follows the connector's Tool permissions.

**Is Auto acceptable?** In **Auto**, Claude can use a tool set to **Needs approval** without asking, unless an automated check flags the action as risky. That check can miss risky actions, and choosing **Skip all approvals** in Cowork removes it as well. New conversations can start in **Auto**, so look at the mode before requesting a change.

**How should each tool be set?** Open claude.ai/customize/connectors/yours, select **Google Calendar**, and find **Tool permissions**.

| Setting | Effect |
|---|---|
| **Needs approval** | The starting value for tools that make changes |
| **Always allow** | Claude can use the tool without asking until you select **Needs approval** again |
| **Blocked** | The tool is turned off |

**Does a scheduled task use the calendar?** Each task has its own approval mode, so select **Manual** on that task too.